**A duplicated field, and the serialization rules of anthropic-sdk-ruby**

A field once appeared twice on the wire because a user's hash held a stray `"model"` string key, while the Anthropic Ruby SDK keys its request bodies by symbol. The lesson recorded in CLAUDE.md is to convert string keys a single time, at the boundary where the hash enters. Timestamps have their own rule: a `Time` is serialized with `iso8601` to produce RFC 3339, and `to_s` is never used. For field names as the API expects them, such as `format` rather than `format_`, the authority is `Converter.dump`.